A second initialization of an MCP tunnel on Claude Platform (research preview), for example one made to rotate the tunnel token, can stay on the tunnel created the first time even when no ID is passed. The reason is that an ID found in the output directory or Kubernetes secret gets reused. This reuse is part of how `setup init` treats an omitted `--tunnel-id`, and it depends on `--output` pointing to the destination that holds the ID.

```bash
docker compose run --rm setup init \
  --api-url <claude-api-base-url> --output dir:/path --token-version 2
```